**Covering everything that can keep an agent active**

Several things can outlast the model response of a Claude Managed Agents (beta) agent, and each has its own remedy. The response stops first, through `user.interrupt` sent alone. A schedule could launch another run, so pause or archive the deployment next. A possibly exposed key needs rotation at its issuing service. Workflow runs survive an interrupt, so a `user.message` must ask the agent to stop them. A running session cannot be archived or deleted; once it is `idle`, archive it to preserve the history and delete it after that history has no further use. In this order, these actions form the procedure for stopping a running agent.